`./workshop breakout customer-support` is the command that runs the customer-support breakout in Anthropic's agent-sdk-workshop repository, an exercise in which an agent handles support tickets.

```
./workshop breakout customer-support
```

The agent starts from the system prompt stored as `SYSTEM_PROMPT` in `config.py`. That starting prompt tells the agent to look up the customer, search the knowledge base, and add a note explaining its reasoning when a ticket requires account changes, refunds or engineering work. Tickets to try include T-1047, the default task, and T-1050, the edge case.